**`session.*` webhook event types (Claude API beta)**

Session event types in the Claude API beta webhooks include `session.created`, `session.pending`, `session.running`, `session.idled`, `session.requires_action`, `session.archived` and `session.deleted`. Every one of them carries `session_id`, the ID of the session that triggered the event. These seven are not the full set, because other types such as `session.status_idled` and `session.thread_created` share the prefix.

```json
{
  "type": "session.requires_action",
  "organization_id": "<organization id>",
  "session_id": "<session id>",
  "workspace_id": "<workspace id>",
  "id": "<deprecated resource id>"
}
```